**Q: How do I change how often Claude asks for approval in VS Code?**

Switch the permission mode, which is the setting that controls when Claude asks for your approval. In the Claude Code VS Code extension, the current mode's name appears at the bottom of the prompt box, the area at the bottom of the chat panel where you type. Click that name and select another mode, such as **Auto**, **Manual**, **Plan**, or **Accept edits**.

As a quick guide: Manual asks before file edits and most shell commands, Plan waits for approval of a described plan, Accept edits changes most workspace files without asking, and Auto has a second model review most actions.